Per-user-group settings for Claude Desktop on Windows can come from a bootstrap server, or from profiles that are all delivered through user policy (`HKCU`). With the user-policy route, check each exported `.reg` file: its path must begin with `HKEY_CURRENT_USER` rather than `HKEY_LOCAL_MACHINE`. The app disregards user policy whenever machine policy (`HKLM`) exists, so this route also depends on leaving `HKLM\SOFTWARE\Policies\Claude` empty.